**Runbook: picking a namespace and loading the connect token for a Claude Enterprise MCP tunnel**

Use this before a Helm or Argo CD deployment of the tunnel stack. The connect token is the credential that an Owner creates on the tunnel's page in claude.ai, and any tunnel client that connects with it can receive any request for the tunnel.

1. **Settle the install name.** `mcp-tunnel` is the standard name. Giving a new install an existing one's name can replace the running stack, so choose a different name containing `mcp-tunnel` when a stack already runs in the `mcp-tunnel` namespace, or when you want another release name. With Argo CD, do the same if an Application or an earlier install's namespace has the name, except when you're reusing your files after a compromise.

2. **Substitute it everywhere.** For this install only, the chosen name replaces `mcp-tunnel` in each step and command, the namespace included.

3. **Create the namespace and the Secret.** Paste the token when prompted, and expect `secret/tunnel-connect created`.

```bash
kubectl create namespace mcp-tunnel
(
  printf 'Connect token: '; read -rs TOKEN; echo
  [ -n "$TOKEN" ] && printf %s "$TOKEN" |
    kubectl -n mcp-tunnel create secret generic tunnel-connect \
      --from-file=connect-token=/dev/stdin
)
```

4. **Handle `AlreadyExists`.** The namespace of a removed install produces this error. Run `kubectl -n mcp-tunnel get secrets`. With no Secret from that install predating step 3, carry on. With one present, stop, because setup keeps any certificate authority (CA) it finds there. Return to step 1 for another name, repeat step 3, and remove the `tunnel-connect` Secret from the old namespace if step 3 put it there.